**Q: I can see the model menu in Claude for Outlook, so I assumed setup was fine, but my messages still fail. The error ends with "or choose another in the model menu." What now?**

Do what it says and choose another model in the menu. On Foundry direct and on LLM gateways that use `gateway_api_format: anthropic`, the menu can appear while the selected model fails.

The 400, 401, 403, and 404 errors then start the same way as when the menu is missing. They lack the added sentence saying that Claude for Outlook needs Opus 4.7 or later, or Sonnet 5 or later, and they lack the Learn more link. The ending you quoted belongs to the 404 error and appears when the menu holds more than one model.